The rollout of redesigned Claude projects was planned in stages. On September 17, 2026, Anthropic said that over the coming week it would expand access to more Claude Code users on the Pro and Max plans. Updated projects across all of Claude, and on Team and Enterprise plans, would come after that. Existing projects on Pro and Max plans would keep working as they did, and Anthropic would upgrade them as the rollout expanded to chat and Cowork.